The escape-to-RFQ window in Claude for Manufacturing, which ends when a request for quote is issued, begins at the moment containment first puts parts at or past a customer. That moment differs from `found_at` and is impossible to reconstruct later. The `ncr-writeup` skill records it on the nonconformance report as `escape_detected_at`, and `root-cause-capa` then carries it onto the supplier-caused flag.